**Q: How often should the tracker from the investment-banking plugin's deal-tracker skill be refreshed, and what about deals that have died?**

Weekly is the minimum. The deal-tracker skill in Anthropic's anthropics/financial-services repository gives its reason plainly: "stale trackers are worse than no tracker". Closed and dead deals are to be archived separately, which keeps the active view clean. A third upkeep rule concerns deals that are still live but falling behind. The skill says to flag deals where milestones are slipping, because "early warning prevents surprises". All three points appear among the skill's Important Notes, which follow its five workflow steps.